**Why two unattended sessions can be configured differently**

Two Claude Code sessions running unattended on the same machine can end up with different models, effort levels, permission modes, providers, or settings. The explanation lies in the place and the manner in which each one was dispatched, because those five properties are drawn from there. Sessions of this kind are called background sessions: complete conversations that continue with no terminal attached. They appear as rows in agent view, the research-preview screen opened by running `claude agents`.